**What happens to the credentials that workers log in with when a self-hosted Claude Managed Agents database gets restored from backup?**

Those credentials are environment keys, and they roll back with the rest of the data. The rollback has two effects:

- A key that you revoked after the backup was taken is valid again, so you have to revoke it a second time.
- A key that you created after the backup no longer exists.

Deal with both while the restored server is running without its sandboxes. The `cma-server-admin` tool in the old release's archive has `list-keys` to review each environment, `revoke-key` for keys that came back to life, and `mint-key` to replace a missing key for your own workers.